**Q: Any hard numbers from Prosper Global on research time saved with Claude?**

One figure concerns research design. Prosper Global, a humanitarian organization that piloted Claude with 13 teams, reported that a design it had estimated at roughly 280 hours was completed in about 20 hours. The 280 hours was the organization's own estimate. Nayid Orozco, its AI Solutions and Delivery Manager, told Anthropic that the change is "not only the hours saved." According to Orozco, the depth of work has expanded significantly, allowing teams to conduct more in-depth analysis and modeling than was previously possible.